**Headers for starting a Managed Agents session from the command line**

Starting a Claude Managed Agents (beta) session from a shell means sending JSON together with an API version, a beta name and a credential. Anthropic's curl example supplies them with these options:

```bash
-H 'Content-Type: application/json' \
-H 'anthropic-version: 2026-10-21' \
-H 'anthropic-beta: managed-agents-2026-04-01' \
-H "Authorization: Bearer $ANTHROPIC_API_KEY" \
```

The version value is `2026-10-21` and the beta value is `managed-agents-2026-04-01`. The request goes by POST to `https://api.anthropic.com/v1/sessions`, the endpoint named Create Session.